Customer service automation, content generation, demand forecasting, and inventory optimization are four areas where AI can be applied in retail. They mark the span of retail-specific, high-impact use cases that a retail leader may need to identify. Teaching readers how to pick out such use cases is one of the aims Anthropic sets for "The enterprise AI transformation guide for retail," as listed in its foreword.